**What details does the ip-legal takedown skill pull out of an incoming DMCA notice?**

In the first step of respond mode (`/ip-legal:takedown --respond`), the takedown skill in Anthropic's claude-for-legal ip-legal plugin has Claude extract six items. They are the sender (entity, signer, address and email), the service provider that notified you, the work the sender claims as theirs, your content alleged to infringe (URLs or identifiers as the sender named them), the date of the takedown or notice, and whether the notice appears to meet §512(c)(3) on its face. For that last item, Claude flags any missing elements, because in the skill's words "a defective notice is not a proper notice."